Error codes are one category of problem that a platform team can meet while delivering Anthropic's Enterprise Frontier Safeguards (EFS) to customers. Registering an organization webhook endpoint on Claude Platform, for instance, can return a 403 or 404 error. The other two categories are changes that get refused and controls that are missing. All three fall under troubleshooting for EFS platforms.